**Credential made in the Console fails, but the API-created one works**

*Weird one. My Claude Managed Agents agent calls a service that reads its key from a JSON body field. A vault credential I created by API works fine, but the one from the Console gets an auth error from the service. Why?*

The defaults differ. `environment_variable` credentials created in the Console are header-only by default, whereas an API create that omits `injection_location` enables both header and body substitution. With body substitution off, the sandbox's placeholder passes through literally in a form or JSON field, and the service rejects it with its own authentication error.

To fix it, tick body injection in the Console form, or `POST` the credential with:

```json
{"injection_location": {"body": true}}
```